**Identity provider sign-in to an Amazon Bedrock proxy: register first**

Identity provider sign-in to an Amazon Bedrock proxy (a server entered as **Bedrock base URL** in the Enterprise Admin Console, other than Amazon Bedrock's own endpoints) depends on the terminal's redirect URI. If the sign-in flow isn't `broker`, the admin registers that URI before developers use Claude Code 2.1.336 or later. Until then, developers signed in to the organization can't sign in to the proxy, and Claude Code refuses every prompt with a message that begins `You are not signed in to your organization's gateway`. Once the URI is registered, developers run `/login` in Claude Code.